**Q: New admin here. How do I tell Claude Desktop on 3P how to sign in to our plugin marketplace?**

Set `credentialKind` on the marketplace's entry in `allowedPluginMarketplaces`. There are four values:

- `"anonymous"` is the default. The host needs no sign-in, and no credential is sent.
- `"userGit"` fits when each user has read access through their own account. Claude Desktop sends the credential from the user's git credential helper, as HTTP Basic for a `url` source (a marketplace served over HTTPS).
- `"credentialHelper"` fits when you supply a token from a script. Claude Desktop sends what that script prints.
- `"inferenceCredential"` fits when your inference gateway or bootstrap server hosts a `url` marketplace. Claude Desktop sends that server's existing credential.